Making someone the admin of a single workspace is a different operation from changing their role in the organization. The Claude Admin API handles the two levels through different calls. An organization role such as `developer` is the `role` argument of `client.organization.users.update` in the Python SDK. Access to a specific workspace is set under `client.organization.workspaces.members` through `workspace_role`. Claude Console administrators unset `ANTHROPIC_API_KEY` and use an access token in `ANTHROPIC_AUTH_TOKEN` for either change.

```python
client = anthropic.Anthropic()

member = client.organization.workspaces.members.update(
    "user_01WxYzAbCdEfGhJkMnPqRsTu",
    workspace_id="wrkspc_01JwQvzr7rXLA5AGx3HKfFUJ",
    workspace_role="workspace_admin",
)
print(member.workspace_role)
```